**First week on this project: how would I apply a different rule to the Finance team in Inference hooks?**

Read `actor.groups` from the request your AI security server receives. Inference hooks are a Claude Enterprise feature, and this field lists one object per group, each giving a `name`. Groups created in claude.ai appear, and so do groups provisioned by your identity provider.

```python
groups = body["actor"].get("groups")
if groups is None:
    in_finance = None  # unknown: use your default policy
else:
    in_finance = any(g["name"] == "Finance" for g in groups)
```

Here `body` is the parsed JSON request in Python. An empty list means the user is in no groups. Names aren't unique or permanent: the check matches every group called Finance, and it stops matching a group once that group is renamed.